Calling Claude Opus 5.6 on Amazon Bedrock's `bedrock-runtime` endpoint from a terminal doesn't require AWS credentials if you have a bearer token. The `ant` CLI normally signs with the default AWS credential chain, but uses the token once it is set in `AWS_BEARER_TOKEN_BEDROCK`.

```bash
AWS_BEARER_TOKEN_BEDROCK="your-bearer-token" ANTHROPIC_BEDROCK_REGION=us-west-2 \
  ant messages create --model us.anthropic.claude-opus-5-6 --max-tokens 1024 \
  --message '{role: user, content: "Hello!"}'
```

Running `ant auth status` with the same region setting shows whether the `Bedrock` row is marked `(active)`. Models numbered 4.6 or lower need `anthropic_version` set to `bedrock-2023-05-31` in a request body on stdin.